Several analysts at a consulting firm have messaged Ingrid to say Claude stopped working for them because they hit their spending cap. Ingrid owns the company's usage-based Claude Enterprise organization, and she has been tallying these complaints by hand to judge whether the caps are too tight.

Claude has a view for this: the "Blocked by a spend limit" section, found at the top of Organization settings > Usage. It shows how spend limits are affecting an organization. The section is built for usage-based Enterprise plans such as Ingrid's. An organization without usage-based seats gets a narrower view and sees only how many members are blocked or near their limit right now. Ingrid can read it alongside the usage limits shown in the "How much is Claude costing?" section of the Analytics Overview page.